**Bundle target, credential and domain entry IDs: `404` conditions**

A Bundle target ID (`btgt_`) can be valid and still return `404` from the Claude Tag API, which is in beta for Claude Enterprise organizations. That happens in three cases: the target belongs to another Bundle, it was detached, or it names a channel or workspace that isn't set up in Claude Tag anymore. Credential IDs (`apc_`) and domain entry IDs (`apr_`) have a single condition, which is that the Bundle in the path doesn't hold them.